Compare the two requests of a Claude tool loop side by side and only the conversation differs: the later one gains Claude's tool call and the tool's result. Everything else is carried over. In the weather example on the Messages API, that means the model ID `claude-opus-5-6`, the limit of 4096, and the full `get_weather` definition all appear a second time, in the fields `model`, `max_tokens` and `tools`.